When its primary model is unavailable, a home-renovation estimator retries the same chat on a backup. The primary is Claude Fable 5.2 and the backup is Claude Opus 5. The developer wonders whether the saved reasoning from earlier turns will make the retry fail.

The retry succeeds, but that reasoning doesn't travel. Claude Opus 5 can't read the thinking blocks that Claude Fable 5.2 produced. The API drops them before the model receives them and doesn't bill for the dropped blocks. Any router or fallback that moves a conversation in this direction should expect the turns after the switch to run without Claude Fable 5.2's thinking.

The opposite move behaves differently: Claude Fable 5.2 reads Claude Opus 5's blocks, so a chat going from `claude-opus-5` to `claude-fable-5-2` keeps its earlier reasoning.